Security teams that want an account of how their field shifted over the year, and how to respond, are the audience for a 90-minute live session that Anthropic held with its partner Tenex. The session can be watched on demand. Its full title is "Claude for Security Leaders: Cyber 101 Virtual Workshop with Tenex."